**Q: I'm new to this. What is an "offline eval" for an analytics agent, and will it tell me how the agent does with real users?**

An offline eval, as Anthropic's data team describes it in its June 3, 2026 article on self-service analytics with Claude, is a simple question/answer pair. The team compares these evals to offline testing for an ML model. They won't tell you how your online agents perform, so they don't answer your second question. What they do provide is a good sense of whether you'll have any critical gaps. The team offers them as one way to fix a pattern it commonly sees: data teams building elaborate analytic environments with no process for understanding how accurate their agents are.